# Briefing: where Claude for Manufacturing deliverables end up

**Subject.** How the Claude for Manufacturing plugin hands its output to the user, as set out in its artifact style guide, `shared/artifact-style.md`.

**The governing constraint.** The guide names one constraint as shaping everything: Microsoft 365 (M365) is read-only by default. Write access is something an admin has to opt in to, and Teams has no write path at all. It follows that no skill in the plugin may assume it can post a message or write a file back into M365.

**What this means for delivery.** Every deliverable is produced in the conversation, and the user places it themselves. An artifact, the HTML page a skill builds, is a thing the user opens, reads, and then saves or forwards. The plugin does not file it away on the user's behalf.

**The page does not replace the reply.** Artifacts are additive. The user still receives the short answer in chat, and the page is where they go when they want the full picture.

**The single exception.** Two live dashboards, Operations and the Quality Register, are handled differently. They are published to the user's own Claude artifact store and updated in place, following the rules in `live-dashboard.md`. The guide sets two limits on how to understand that store: it is not M365, and it is not a system of record. Being published does not loosen the styling, since everything in the artifact style guide applies to both dashboards unchanged.